**When are structured outputs switched off for Claude Fable and Claude Mythos models?**

*A colleague mentioned some account setup where schema-constrained responses stop being available on certain Claude models. Which setup is that?*

Three conditions must coincide. The organization is under EFS ZDR (Enterprise Frontier Safeguards zero data retention, which is in beta), it uses a customer-managed key, and the request goes to a Claude Fable or Claude Mythos model. In that combination, structured outputs on the Claude Messages API (`/v1/messages`) are turned off.

Otherwise, structured outputs are rated "Yes (qualified)" for both Legacy ZDR and EFS ZDR: prompts and Claude's outputs are not stored, and only the JSON schema is cached, for up to 24 hours since last use. EFS ZDR eligibility ratings cover `api.anthropic.com` only.